**Dynamic workflows in Claude Code**

A dynamic workflow is a script that runs many subagents (delegated workers with their own context) and cross-checks their results. The script holds the plan, in place of Claude's turn-by-turn judgment. In Claude Code it is the choice when a job outgrows a handful of subagents, needs more than a single pass, or needs findings verified against each other. Typical jobs are a codebase-wide audit, a 500-file migration, cross-checked research, or a plan drafted from several angles.